Before a meeting can be scheduled for a new Zoom user, the user has to exist, and the caller needs the resulting `user_id` and `status`. The Zoom plugin for Claude in anthropics/knowledge-work-plugins obtains both at the start of its user-and-meeting creation flow. It picks one of four actions, `"create"`, `"autoCreate"`, `"custCreate"` or `"ssoCreate"`, and sends it in a request to `https://api.zoom.us/v2/users`, the call that the plugin's guide writes as `POST /users`.